**Q: I skimmed the tool list for the Commerce Layer Metrics plugin in the Claude marketplace, and the general tools seem to follow one naming pattern across resources. Am I reading that correctly?**

You are. The Commerce Layer Metrics MCP server, which exposes tools for the Commerce Layer Metrics API, pairs three resources with four tool types. The resources are orders, carts and returns. The types are breakdown, date-breakdown, search and stats. Each name is the resource, a hyphen and the type, which gives twelve tools in this group. For orders, the four are:

- `orders-breakdown`
- `orders-date-breakdown`
- `orders-search`
- `orders-stats`

Replace `orders` with `carts` or `returns` to get the other eight. The server also lists more specific tools outside this pattern, such as `orders-by-day`.